Pointing `served_version_id` at an earlier version that worked makes the server register that version's skills with claude.ai again. In the Claude Plugins API, this is the fallback once you give up retrying `registration_pending`, the error for files that were stored without completed skill registration. The change has a permanent side effect: it pins the plugin, so later versions are served only when someone chooses them, and the pin cannot be undone.